**Counting on a safety net that mostly isn't there**

Gabriel assumes that if his chosen SSH program has any problem on a Windows laptop, Claude Desktop will quietly connect another way. He plans a rollout of Git for Windows' `ssh.exe` without a pilot.

The fallback is narrow. With `sshTransport` set to `system-openssh` and a client named in `sshClientPath`, Claude Desktop's built-in SSH client tries the connection in only two cases: the named file exists but Windows won't start it, or the file gives no answer when Claude Desktop tests it. A missing file makes every SSH connection fail, and a client that misses a condition, such as the folder or version, fails with "Ask your IT team to fix the configured SSH program". To see which client connected, Gabriel searches `ssh.log` for `master ready for` (OpenSSH) or `[SSH2Connection] Connected to` (built-in).